Noor embeds a process sandbox in a Linux data tool. She sets no limits on writing and only hides one folder from reading, so she expects files to move about exactly as on the host. A direct rename from `/tmp` to `/home` fails anyway.

In Anthropic Sandbox Runtime (srt), a wrap carrying no write restrictions has the same shape as `allowWrite: ["/"]`. This covers `filesystem.disabled` with credential masks still in force, and a library caller that passes no write config while a `denyRead` entry or a mask still seeds a pin.

The whole tree is bound writable. It receives the same pins (ancestors of protected paths turned into mountpoints that cannot be renamed or removed) and the same writable covers over top-level directories. The `EXDEV` boundary between those directories applies too: `mv` falls back to a copy, while `ln` and a raw `rename(2)` fail.